A robotics lab packages its plugin with a build script that password-protects the bundle and tucks in a `samples.zip`. The upload is refused with `400`.

Plugin and version uploads in the Plugins API for Claude Enterprise organizations take one of two forms: a set of individual files, or a single archive. That archive is a ZIP file named with `.zip` or `.plugin`, and it may wrap its contents in one top-level folder. Compression has to be DEFLATE or STORE, encryption is not allowed, and neither are symbolic links. Nothing inside the upload may have a name ending in `.zip`, although packaged MCP servers with `.mcpb` or `.dxt` names are permitted.

The lab should drop the password and unpack the samples into an ordinary folder, then resend to `POST /v1/organizations/plugins`, or to `POST /v1/organizations/plugins/{plugin_id}/versions` for an existing plugin. Its bundled `.mcpb` server can stay.